**After an MCP working group is sponsored**

A new working group in the Model Context Protocol (MCP) project moves on to its charter once it has sponsorship. The proposers submit the charter, a document that among other things records the group's decision rights and names its Discord channel. The WG Lead, the working group's operational leader, approves the initial member list.